GleanMark, a U.S. trademark research plugin for Claude, lists several tools for analysis, availability checks and comparison. Three names begin with "analyze": `analyze_portfolio_risk`, `analyze_prosecution_history` and `analyze_ttab_proceeding`, where TTAB means Trademark Trial and Appeal Board. Two begin with "check": `check_brand_availability` and `check_domain_availability`. The tool for comparison is named `compare_marks`. These six are part of a longer tool list.